A Foundry resource is the upper level of the two-level structure that Claude in Microsoft Foundry uses. It holds your security configuration and your billing configuration. Beneath it sit deployments, each of which is an instance of a Claude model that your code calls through the API. Setup follows that nesting: the Foundry resource is created first, and then you add one Claude deployment to it, or several.